A revenue operations manager at a software company wants every prospect to get a message that feels written for them, but she has six reps and thousands of names on her list. Clay was built for teams like hers. It is an AI-powered platform that helps RevOps (revenue operations) and growth teams run highly personalized sales outreach at scale. According to Anthropic's case study on the company, Clay uses Claude, through the Claude Platform, to meet its users' demand for AI-powered outreach that is both high in quality and cost-effective. On Clay, a team like hers can use Claude to identify leads, enrich the data about them and generate personalized sales messages.